When should Security be brought in on a breach, and when does a matter go to the business? Those two questions, along with the identity of the general counsel or chief legal officer (GC/CLO) and the data protection officer's (DPO's) reporting line, make up the full escalation matrix gathered from users who select in-house as their practice setting. Claude collects the answers under instructions in `cold-start-interview`, the setup skill of the privacy-legal plugin in Anthropic's claude-for-legal GitHub repository.